**Glossary: Terms Met When Enabling Context Editing in the Claude API**

**Context editing.** A beta feature of Claude Platform that clears selected content from conversation history as it grows, giving runtime control over what Claude receives.

**Context edit.** One of the clearing operations: tool use clearing or thinking clearing. These edits are applied in real time.

**`context_management`.** The part of a `/v1/messages` request through which context editing is used. That combination of endpoint and setting is what the feature's data handling terms cover.

**Beta header.** A value attached to a request to reach experimental features and new model capabilities ahead of their inclusion in the standard API.

**`context-management-2025-06-27`.** The particular beta header that context editing requires. It resembles the name `context_management`, but the two are separate: the header uses hyphens and ends in a date.

**Zero data retention (ZDR).** A data handling category on Claude Platform. Context editing is eligible for it, with one qualification: restrictions apply to Covered Models.

**HIPAA eligibility.** A second data handling category, listed separately from ZDR. Context editing is not eligible, so a `/v1/messages` request with `context_management` is ZDR eligible (subject to the Covered Models restrictions) without being HIPAA eligible.

**Prompt caching.** A Claude Platform feature that lowers cost and latency by caching prompt prefixes. It belongs in this list because context editing interacts with the cache, so a developer who uses both features should learn how they affect each other.